**Q: One of our integration tests sends a huge prompt with a huge `max_tokens` and expects an HTTP 400. It passes on Claude Opus 4.1 and fails on Claude Opus 5.6. Is that a bug?**

A: No, the two models check size differently. Claude Opus 4.1 adds your input to `max_tokens` (`maxTokens` in Java and PHP, `MaxTokens` in C# and Go) and returns a 400 error when the total exceeds the context window, unless the request carries the `model-context-window-exceeded-2025-08-26` beta header. Claude Opus 5.6 accepts that same Messages API request provided the input by itself fits. Update the test: on Claude Opus 5.6, a response that fills the window ends with the stop reason `model_context_window_exceeded`, and your code should handle it.